An observability backend that is overloaded, throttling requests, or failing internally is the likely story behind a 408, 429, or 5xx HTTP error on OpenTelemetry spans sent by the Claude API; those responses are retried a limited number of times. A backend that declines a delivery because of, say, its format or size tends to answer with a different 4xx status, meaning one outside 401, 403, 404, 408, and 429.